Safety takes priority over a JSON schema in Claude structured outputs. When a supported model such as `claude-sonnet-5-6` turns down a request on safety grounds, its message overrides the schema constraints, so a parser might receive output of the wrong shape. The HTTP status won't reveal this, since it is 200, and you still pay for whatever tokens were generated. What identifies the case is `stop_reason: "refusal"` in the response.